An IT administrator keeps an inventory of the software add-ons that his colleagues use with Claude. A litigation team has asked about the Relativity plugin, and he needs to record how many tools it brings and how to recognize them by name.

The Claude marketplace listing for the Relativity plugin shows 24 tools for working in RelativityOne. They are easy to spot because every name begins with the same prefix, `relone_`. The list opens with `relone_connection_status` and closes with `relone_list_object_types`.

Between those two are tools named for clients, matters, users, groups and workspaces, such as `relone_list_clients`, `relone_create_matter`, `relone_list_users`, `relone_list_groups` and `relone_get_workspace`. His inventory entry can therefore read: Relativity plugin for Claude, 24 tools, all prefixed `relone_`.